Claude API access tokens belong in the scope of a migration out of `limited` sandboxes in Claude Managed Agents (beta), and so do other Claude credentials. The Claude API rejects certain calls made by code in these cloud sandboxes, and the rejection is not confined to API keys: other credential types can fail on the same listed calls. Count them in when searching for credentials, checking ownership and moving calls.